# How to protect credentials from sandboxed commands in Claude Code

Claude Code's sandbox isolates Bash commands from your filesystem and network on macOS, Linux and WSL2. The `sandbox.credentials` group adds control over secrets by denying or masking credential files and variables for those sandboxed commands.

1. **Turn the sandbox on.** Set `sandbox.enabled` in any settings file: user (`~/.claude/settings.json`), project (`.claude/settings.json`), local (`.claude/settings.local.json`) or the managed settings your organization deploys.

2. **Cover environment variables.** Use `sandbox.credentials.envVars` to deny or mask a variable. Any of the four files accepts it.

3. **Cover files.** Use `sandbox.credentials.files` to block or mask reads of a credential file inside the sandbox. It shares the any-file scope of its parent key, `sandbox.credentials`.

4. **Decide about common locations.** `sandbox.credentials.preset` chooses whether the sandbox hides well-known credential directories such as `~/.ssh` and `~/.aws`. Put it in user or managed settings, since project and local files are outside its scope.

5. **Handle AWS if you use it.** When your AWS key variables have custom names, `sandbox.credentials.awsPairs` links them into one credential for re-signing. `sandbox.credentials.sigv4` chooses whether streaming, presigned or SigV4A requests to AWS fail or pass through. Both keys are limited to user or managed settings.

6. **Allow plain HTTP only for test setups.** `sandbox.credentials.allowPlaintextInject` lets masked credentials reach plain HTTP services, and it is meant for trusted test networks. This key is also user or managed only.

The split is simple to remember by file: a repository can carry `envVars` and `files`, while `preset`, `awsPairs`, `sigv4` and `allowPlaintextInject` come from you or your organization.